**`sshHostSandboxUnavailable` in Claude Desktop on 3P**

`sshHostSandboxUnavailable` is an enum key in Claude Desktop on 3P, available since version 6.28899.2, that decides what happens when the sandbox cannot start on an SSH host. It takes `warn` or `refuse`. By default, sessions run without the sandbox and show a warning. With `refuse`, the app stops new SSH sessions wherever the sandbox cannot start, and all of them on Windows hosts. The key gives no protection against the host's account, repository settings, hooks, MCP servers, `!` commands or approved terminal commands.